Team and Enterprise users of Claude Code no longer see an approval prompt before settings fetched from Anthropic's API take effect, starting with version 2.1.316. If a stored copy of those settings fails to verify, Claude Code refuses it. Both behaviors are part of that release's change to server-managed settings.